Claude 5-series support in the beta MCP connector, which links the Messages API to remote Model Context Protocol (MCP) servers, spans five families. Opus has `claude-opus-5-6`, `claude-opus-5-5` and `claude-opus-5`. Sonnet has `claude-sonnet-5-6`, `claude-sonnet-5-5` and `claude-sonnet-5`. Haiku has `claude-haiku-5-5`. Fable has `claude-fable-5-2`, `claude-fable-5-1` and `claude-fable-5`. Mythos has `claude-mythos-5-2`, `claude-mythos-5-1` and `claude-mythos-5`. The connector also supports `claude-mythos-preview`.